Twelve US dollars paid for one million input tokens plus one million output tokens on a model that Anthropic released on December 21, 2026. Of that total, $2 USD went to the input and $10 USD went to the output. The release was aimed at coding, agent, and enterprise workloads that are well scoped. It is called Claude Sonnet 5.6, and `claude-sonnet-5-6` is its model ID.